`output_format` has two forms in code written for the `anthropic` Python SDK, and the upgrade from 0.x to 1.x treats them differently. The helper argument that takes a model class, `output_format=Model`, is unchanged in 1.x. The form that takes a raw dict, `output_format={...}`, is the one affected. Each hit for the name therefore has to be sorted by what follows the equals sign.

```python
output_format=Model    # helper argument: unchanged in 1.x
output_format={...}    # raw dict: affected by the upgrade
```